Discernment is the term Anthropic's AI Fluency course uses for reading and evaluating Claude's result before using or sharing it. Applied to a new hire's first-week plan, the checks go in order. Open each cited file and confirm that dates, names, and systems match. Check that the leave addendum is the one for the hire's location. Compare the plan with one written for an earlier hire. Ask the hiring manager about each item marked "to confirm." If something is wrong, say so in the same chat and ask Claude to correct the plan.